**Q: I sent a bunch of Claude API requests ten minutes ago, and the minute buckets for that period are empty. Did my usage get lost?**

Most likely it hasn't arrived yet. In the legacy Usage and Cost API for Claude Console organizations, usage typically shows up within about 30 minutes after a request completes, and the delay can run longer than that.

A time bucket is the fixed interval (`1m`, `1h`, or `1d`) in which `/v1/organizations/usage_report/messages` aggregates usage. A bucket that closed within roughly the last 30 minutes can be returned incomplete, or even empty, until its data comes in. Query that range again later, and treat numbers from very recent buckets as provisional in any alert or dashboard.